**`UserPromptSubmit` hooks and code output from v2.1.328**

`UserPromptSubmit` hooks don't receive code output on Claude Code v2.1.328 or later. Code output here is what comes back from the JavaScript that Claude writes in Code Mode, an experimental feature for making tool calls from code. Updating therefore lets through output that such a hook blocked on an earlier version. Order matters if you rely on the hook to check that output: move the check to a `PostToolUse` hook first, and update afterward.